**Q: I set up the ip-legal plugin a while ago and now want to tweak one setting. Do I have to go through the whole setup interview again?**

No. The ip-legal (IP Counsel) plugin in Anthropic's claude-for-legal GitHub repository has a `customize` skill for this, run with `/ip-legal:customize`. It changes one thing in your IP practice profile, the configuration written by the cold-start interview, without repeating that interview and without hand-editing YAML. The skill is meant for requests like "change my [thing]", "update my profile", "edit my config" or "customize". As its argument you can give either a section name or a description, in your own words, of what you want changed.